**Q: Code review question: our Claude agent loop never prunes expired `clear_at` system messages from the history. Is that a bug?**

**A:** That behavior is correct, and pruning would be the mistake. A turn-scoped system message, written with `"clear_at": "next_user_message"` under the beta `mid-conversation-system-clear-at-2026-08-21`, stops applying by itself when the next user message comes. The entry should still remain in `messages`, for two reasons. Leaving it there lets the prompt cache keep matching, and it keeps the thinking blocks that came later valid. A loop that reminds a quiet agent to send progress updates on the Claude API therefore only appends: assistant content, tool results and the occasional reminder, with nothing taken out.